To confirm that an Agent Skill's scripts do what the Skill claims, an enterprise reviewer runs them in a sandbox and compares their outputs with the Skill's description. That test follows a complete read of the directory, which covers more than `SKILL.md`: referenced markdown files, bundled scripts and resources are all included. These are the opening steps of the review checklist, and they apply ahead of deployment whether the author works inside the organization or is a third party.